**Checking a PagerDuty rotation before creating it**

Before committing a new on-call rotation to PagerDuty, its definition can be dry-run to see the rendered rotation, and no schedule is created in the process. That check is `POST /schedules/preview`. The definition names a `time_zone` and `schedule_layers`, where a layer sets its `start`, its `rotation_virtual_start`, a turn length in seconds such as 604800, and the users who rotate:

```
{"type":"schedule","name","time_zone","schedule_layers":[{"start","rotation_virtual_start","rotation_turn_length_seconds":604800,"users":[{"user":{"id","type":"user_reference"}}]}]}
```

Sending that object as `schedule` to `POST /schedules` creates the real schedule, per the pagerduty-api skill reference in Anthropic's claude-tag-plugins repository.